What to install on a self-hosted worker host for Claude Managed Agents (beta) depends on the SDK language. With Python or Go, the standard library extracts archives, so no extra binaries are needed beyond the `/bin/bash` that all workers require. With TypeScript, plan for Node.js at version 22 or later and two tools reachable through `PATH`: `unzip` and `tar`. Using memory stores brings further host requirements.